Log files from a vintage-car valuation agent show many web searches trimmed to fit the search provider's length limit. The developer worries that lost words are weakening the reports and considers ruling out Claude Fable 5.2.

Anthropic met the same constraint in its November 3, 2026 runs of DeepResearch Bench II, a benchmark for research agents, on the Messages API. Its search tool cut any query over 120 characters at the last whole word and told the agent it had done so. This affected 57% to 59% of searches on pre-release Claude Fable 5.2, 49% on Claude Sonnet 5.5, and 26% to 31% on Claude Opus 5.5 and Claude Fable 5.1. Within a task, Fable 5.2's runs with more cut searches did not score lower.

The developer can mirror that design, cutting at a word boundary and reporting the cut, then check his own report quality against trim counts.